**Wait, fix it yourself, or contact Anthropic? Sorting EFS check results**

Checking a workspace after you turn on Enterprise Frontier Safeguards (EFS, in beta) on Claude Platform on AWS produces results that call for one of three responses.

**Wait.** The first new object has just appeared under `slab/` or `safeguards-data/slab/` in the bucket that receives Sealed Safety Data (prompts, responses and model reasoning, encrypted in Anthropic's format). Count 10 minutes from that object before real traffic begins. Until the time is up, the workspace should get only test requests with no sensitive data.

**Fix it yourself.** On the Claude Console Workspaces page (platform.claude.com/settings/workspaces), the selected workspace has a **Cases, transcripts** entry under **Data retention**, which should match your choice under **Safety Case and Transcript storage**. When it reads **Not copied to your storage**, open the workspace's Data retention page, select your bucket under that setting, and click **Save**.

**Contact your Anthropic account team.** Three findings belong here:

- **Cases, transcripts** is missing or shows some other bucket. Make contact before you send real traffic.
- Another workspace already sends data to the Sealed Safety Data bucket. New objects then don't show that your change took effect, so ask before you send real traffic.
- AWS CloudTrail shows an `AssumeRole` call into the IAM roles that your setup created, and the caller isn't the Anthropic AWS account that your setup file named. Setup files from the Claude Console name account `804820989669`.